By area is the density mode that the `daily-production-report` skill, in the Claude for Manufacturing plugin, uses for its floor view when more than 60 confirmed machines are drawn. It produces one schematic per zone, following the order of the plant's drawing, and gives each schematic its own legend line. A plant overview comes before them, with one block per zone. Each block takes the colour of the zone's worst machine and shows the state counts, as in "Cell 3: 2 poor, 1 watch, 9 OK".